A physician-scientist is trying to move her lab's findings toward patients. Two things stand in the way: she has several possible directions and no orderly way to choose among them, and she will need a written plan for a human study that meets FDA and NIH requirements.

The Bio Research plugin for Claude lists capabilities for both needs under translational work, the stage that carries research toward clinical use. According to its Claude marketplace listing, the plugin can generate FDA/NIH-compliant clinical trial protocols, a protocol being the written plan for a trial. It can also apply a systematic research problem selection framework. She could use the framework for the choice among directions and the protocol generation for the study plan. Clinical trial design is also among the plugin's common workflows.